Keiko administers cloud infrastructure for a retailer that uses Claude Platform on AWS. A colleague asks her to remove an outdated product catalog that was uploaded there. The shell she works in holds AWS credentials, and she needs a command that uses them.

On Claude Platform on AWS, the Delete File request is signed with AWS SigV4, the signing that curl's `--aws-sigv4` option performs, and it names the workspace in the `anthropic-workspace-id` header:

```bash
curl https://aws-external-anthropic.$AWS_REGION.api.aws/v1/files/$FILE_ID \
    -X DELETE \
    -H 'anthropic-version: 2026-10-21' \
    --aws-sigv4 "aws:amz:$AWS_REGION:aws-external-anthropic" \
    --user "$AWS_ACCESS_KEY_ID:$AWS_SECRET_ACCESS_KEY" \
    -H "x-amz-security-token: $AWS_SESSION_TOKEN" \
    -H "anthropic-workspace-id: $ANTHROPIC_AWS_WORKSPACE_ID"
```

The region appears twice, once in the host name and once in the signing string. The access key ID and secret go to `--user`, the session token goes in `x-amz-security-token`, and `FILE_ID` holds the ID of the file to delete.